A code reviewer is asked to check the safeguards in a shopping assistant built from Anthropic's commerce-agents repository. She opens the package that runs the conversation loop, `shopping_agent_runtime`, and does not find the safeguards defined there.

The repository calls these checks gates, and the shopping agent's gates are fencing, provenance, caps and memory validation. The gates themselves are in two other packages, `shopping_agent` and `commerce_common`. The `shopping_agent_runtime` package is the turn loop on the Messages API, and it executes tool calls through `shopping_agent.executor`.

The reviewer should begin with `docs/safety.md`, which lists the gates, and then read the code in `shopping_agent` and `commerce_common`. A review limited to `shopping-agent/runtime-messages-api` would miss the code in which the gates are written.